**Q: Suppose I only care about results from a couple of particular sites, or articles published during a certain period. Can Claude limit things that way with AWS Web Search?**

Yes. With the AWS Web Search plugin from the Claude marketplace, Claude can narrow a search to specific domains, or it can narrow a search to a publication-date window, meaning a range of dates in which the results were published. Each result also comes with its URL and publication date. This narrowing is something Claude does for a search. It is distinct from the domain blocklist, which administrators set on the AgentCore Gateway and which applies to every search.